# Glossary: Terms Behind Claude's Multilingual Performance Figures

**Multilingual support.** A stable Claude capability for handling tasks across many languages, with strong cross-lingual performance relative to English.

**Zero-shot.** Describes a task given with no worked examples in the prompt. Claude is particularly strong on zero-shot tasks across languages, and Anthropic's published multilingual scores are zero-shot.

**MMLU.** Short for Massive Multitask Language Understanding, the test set on which the multilingual benchmark is built.

**Global-MMLU.** The extension of MMLU to 42 languages. Anthropic publishes Claude's results for English and 14 other languages, all measured with adaptive thinking at the `max` effort level.

**Relative score.** A language's score as a percentage of the same model's English score. English is 100% by definition for each model, so the figures compare languages inside a model and do not rank models. Differences under about 1 percentage point are measurement noise.

**Range.** The spread of a model's relative scores over the 14 non-English languages. Claude Haiku 5.5 runs from 87.0% to 98.1%, Claude Sonnet 5.6 from 95.0% to 99.2%, Claude Opus 5.6 from 97.2% to 99.6%, and Claude Fable 5.2 from 98.5% to 99.8%. Spanish marks the top in each case, sharing it with Brazilian Portuguese on Haiku 5.5.

**Largest gaps.** The languages furthest from a model's English score, which are Yoruba, Swahili and Bengali. In that order, Claude Fable 5.2 scores 98.5%, 99.2% and 99.2%; Claude Opus 5.6 scores 97.2%, 98.4% and 98.8%; Claude Sonnet 5.6 scores 95.0%, 97.7% and 98.0%; and Claude Haiku 5.5 scores 87.0%, 94.0% and 95.4%. Yoruba is the low end of every range.